Font files for a type foundry are built by scripts that depend on installable libraries. The foundry's developer would like Claude to run that work in the cloud instead of on his laptop, with package managers and MCP servers permitted.

In Claude Managed Agents (beta `managed-agents-2026-04-01`), those choices belong to an environment, created with `POST /v1/environments`. In cURL:

```bash
HEADERS=(
  -H "Content-Type: application/json"
  -H "x-api-key: $ANTHROPIC_API_KEY"
  -H "anthropic-version: 2026-10-21"
  -H "anthropic-beta: managed-agents-2026-04-01"
)

curl -X POST https://api.anthropic.com/v1/environments \
  "${HEADERS[@]}" \
  -d '{
    "name": "my-dev-env",
    "config": {
      "type": "cloud",
      "networking": { "type": "limited", "allow_package_managers": true, "allow_mcp_servers": true }
    }
  }'
```

The body has a `name` and a `config`. Inside `config`, `"type": "cloud"` sets the kind of environment, and `networking` uses the `limited` type with `allow_package_managers` and `allow_mcp_servers` both `true`. A session later points at the environment through its `environment_id` field, with a value such as `env_abc123`.